# Naming tables and columns across five SQL dialects

The data plugin in Anthropic's knowledge-work-plugins GitHub repository includes a skill called data-context-extractor. Among its files is `references/sql-dialects.md`, a SQL dialect reference that instructs Claude to include, in each skill it generates, the entry that matches the user's data warehouse. A dialect is the variant of SQL that one database system accepts, and the file has five entries: BigQuery, Snowflake, PostgreSQL/Redshift, Databricks/Spark SQL and MySQL.

Each entry opens with the way a table is named. BigQuery puts the three-part name `project.dataset.table` inside backticks. Snowflake writes `DATABASE.SCHEMA.TABLE`. PostgreSQL and Redshift use `schema.table`, lowercase by convention. Databricks/Spark SQL accepts `catalog.schema.table` with Unity Catalog, or the shorter `schema.table`. MySQL wraps the database name and the table name in separate backticks:

```
`project.dataset.table`   BigQuery
`database`.`table`        MySQL
```

Letter case matters in two of these systems. Snowflake identifiers are uppercase by default unless they are quoted, so a case-sensitive name goes in double quotes, as in `"Column_Name"`. In MySQL the operating system decides: table names are case-sensitive on Linux and not on Windows.

The dialects also differ in whether a query can ask for every column but one. Three of them have a keyword for it:

```sql
SELECT * EXCEPT(column_to_exclude)    -- BigQuery
SELECT * EXCEPT (column_to_exclude)   -- Databricks SQL
SELECT * EXCLUDE (column_to_exclude)  -- Snowflake
```

PostgreSQL/Redshift and MySQL have no EXCEPT for column selection, and a query in those dialects has to list the wanted columns explicitly.